Claude Opus 4.6 has no fast mode support, yet it treats one kind of fast request specially. If a request sets `speed: "fast"` and carries the `fast-mode-2026-02-01` beta header, the call succeeds, runs at standard speed, and reports `"standard"` in `usage.speed`. This behavior does not extend to Claude Models on Google Cloud (Anthropic managed). There, the same Claude Opus 4.6 request gets a `400` error whether or not the header is included.